An engineering manager is asked whether her team may use a tool that proposes follow-up prompts for Claude. Her one worry is a stray key press: could touching a number key send an instruction that nobody has read?

With the next-steps plugin from the anthropics/claude-plugins-community repository, a number key does not send anything. Its README states: "The plugin never submits a prompt on its own." Pressing `1`, `2` or `3` from an empty prompt box, or clicking a suggestion, only writes that prompt into the box as a draft. The draft waits there for editing, and the user presses Enter to submit it.

A teammate who hits `3` by mistake on a suggestion such as `/code-review high` ends up with that text in the prompt box. The command has not been sent, and the teammate can change it before deciding to press Enter.